**Streaming with thinking on, and I need the finished message for the next turn. Assemble it by hand or is there something built in?**

Use what's built in. The Claude SDKs provide a helper that builds the final message from a stream, and its name differs by language. Letting it do the assembly ensures that every thinking block keeps its `signature`.

The signature is easy to lose in hand-written code because it doesn't travel with the thinking text. It comes in its own `signature_delta` event after the `thinking_delta` events. The API needs that value to verify that Claude wrote the block and to restore the reasoning later. Once the helper returns the message, add its `content` to `messages` unchanged as one assistant message.